**I thought a blocked domain in Claude Tag was absolute. Can anything override the block?**

Yes, a rule at a narrower scope can. Agent Proxy, the boundary that checks outbound requests from Claude Tag's sandbox, blocks a request whose destination is a blocked domain that applies to the Slack channel, as long as no domain entry or connector at a narrower scope allows it. If such an entry or connector does exist at a narrower scope than the block, the block doesn't stop the request. Without one, the request is refused even when an allow layer, such as the environment's network access setting, would otherwise have let it through. When auditing a block, check for narrower-scope domain entries and connectors that cover the same domain.